**ILIKE and regex matching in sql-queries**

`ILIKE` is the case-insensitive pattern operator that the sql-queries skill (Data Analyst plugin, anthropics/knowledge-work-plugins) shows for PostgreSQL, Snowflake and Redshift. BigQuery lacks it, so the skill lowercases the column and uses `LIKE`. Regular-expression matching has a separate form in each dialect, and BigQuery's patterns are raw strings such as `r'pattern'`.

```sql
column ILIKE '%pattern%'              -- PostgreSQL, Snowflake, Redshift
LOWER(column) LIKE '%pattern%'        -- BigQuery

column ~ '^regex_pattern$'            -- PostgreSQL
REGEXP_LIKE(column, 'pattern')        -- Snowflake
REGEXP_CONTAINS(column, r'pattern')   -- BigQuery
REGEXP_EXTRACT(column, r'pattern')    -- BigQuery
REGEXP_INSTR(column, 'pattern') > 0   -- Redshift
```